**Diagnosing proxy symptoms in Anthropic Sandbox Runtime (srt)**

srt restricts a process's network access by sending it through a filtering proxy. These symptoms have known causes.

**JVM tools on macOS and Linux**

*A 407, or a failed direct connection, from Gradle, Maven or Bazel's gRPC remote cache.* This is the JVM's behaviour without srt's Java agent. The JVM disregards `HTTPS_PROXY`/`NO_PROXY`, selects a proxy by the `https.proxyHost` system properties, and takes proxy credentials only through `java.net.Authenticator`.

*`Picked up JAVA_TOOL_OPTIONS: …` on stderr.* This is expected: srt injects the agent through that variable, so every JVM prints the line. A value you inherited is preserved unless it is a denied credential env var.

*The JVM uses other proxy settings.* Check its command line, because explicit `-D` proxy properties take precedence over the agent.

*A Java tool refuses to start.* A jlink'd runtime lacking the `java.instrument` module cannot load agents. Unset `JAVA_TOOL_OPTIONS` in that tool's command.

**With `network.tlsTerminate`, which decrypts tunnels inside the SRT process**

| Symptom | Cause |
|---|---|
| `503` with `X-Proxy-Error: too-many-tunnels` | The CONNECT came past `maxTunnels` (default 256); TLS and non-TLS CONNECTs are both refused |
| Tunnel closed during setup | The TLS handshake outlasted `handshakeTimeoutMs` (default 10 s), counted from the CONNECT |
| `421` | `requireHostMatch` is set, and the client's server name does not match or is not a plain DNS name |
| Certificate names the CONNECT target | The ClientHello had no server name or a non-plain one, or `requireHostMatch` is set |
| `400` under Bun | An HTTP/1.1 request in the tunnel had no `Host` header, which Node's parser already rejects |
| `sni` in `filterRequest` differs in case | The server name is lower-cased, a change from the earlier per-tunnel listener |